Structured outputs are available on seven models from the Fable and Mythos families. The feature makes a response on Claude Platform follow a schema so that code can parse it. Fable support covers `claude-fable-5-2`, `claude-fable-5-1` and `claude-fable-5`. Mythos support covers `claude-mythos-5-2`, `claude-mythos-5-1`, `claude-mythos-5` and `claude-mythos-preview`. A number of Opus, Sonnet and Haiku models are supported as well.